**Q: I'm new to this connector. What does the CloudBees Unify MCP Server offer for custom properties on feature flags?**

Five tools for flag custom properties appear on the Claude marketplace listing for the CloudBees Unify MCP Server, the connector that gives AI agents direct access to the CloudBees Unify DevSecOps platform. Three are named for adding, deleting, and listing: `flag_custom_properties_add`, `flag_custom_properties_delete`, and `flag_custom_properties_list`. The other two have usage in their names: `flag_custom_properties_flag_usage_per_environment` and `flag_custom_properties_target_group_usage`. All five share the `flag_custom_properties_` prefix, which sets them apart from other feature flag tools in the list, such as `flag_configuration_get` and `flag_target_groups_add`.